**Worked example: a non-lawyer reaches the end of a termination review**

An HR business partner runs `/termination-review`, a skill in the employment-legal plugin from Anthropic's claude-for-legal repository, on a planned performance termination. This walkthrough follows what the skill instructs Claude to do once the checklist is finished.

*Checking the role.* A "Go" recommendation or a term-day checklist marked ready cannot be issued yet. Claude first reads `## Who's using this` in `~/.claude/plugins/config/claude-for-legal/employment-legal/CLAUDE.md`. In this case the Role is Non-lawyer, so the consequential-action gate is triggered.

*Asking the question.* Claude asks whether the HR partner has reviewed the termination with an attorney. The answer is no. Had it been an explicit yes, the review could have continued to its recommendation.

*Producing the brief.* Without that yes, "Clear to proceed" is withheld. Claude assembles a brief for counsel: who the employee is, the jurisdiction, reason and planned date; each high-risk flag in detail; findings on final pay, PTO, required notices and mass-layoff rules with their citation origins; the severance and release analysis, including OWBPA or other older-worker-protection angles; open questions; the claim theory these facts would support; and questions for the attorney. Any memo can still be delivered, provided it is marked DRAFT and flagged for attorney review.

*Closing.* The review ends with a next-steps decision tree built according to `## Outputs` in the same CLAUDE.md file. Five default branches exist: draft the X, escalate, get more facts, watch and wait, and something else. They are only a starting point, so Claude tailors them to this review, and the lawyer picks the branch.